Proofreading, translation and text transformation for Word are NLP-powered document processing capabilities that a .NET application can gain through the DevExpress AI-Powered Extensions for Office File API. In the Claude marketplace, the DevExpress Office & PDF File API plugin carries a skill for building applications with these extensions, named `devexpress-office-file-api-ai-powered-extensions`.